The Wix connector, according to its listing in the Claude marketplace, offers two ways to get a website. A user can create a professional website from a prompt. Alternatively, a user can bring a site already built with code or with another AI tool and publish it with hosting, which the listing calls reliable, and with the user's own domain.